Allium is a connector listed in the Claude marketplace under the line "Query and analyze blockchain data with Allium." It lets a user query and analyze blockchain data inside Claude. According to its listing, a user can ask a question about that data and go from question to analysis in one conversation. The marketplace page offers an "Add to Claude" link for the connector.